In-house counsel who want to see legal holds across all their matters at once have two routes in the litigation-legal plugin of Anthropic's claude-for-legal repository. One is a standalone command given without any matter slug; the other is the portfolio rollup from `/portfolio-status`, which includes the hold report as a section. Either way the data comes from the matter log `_log.yaml`, and the mode that builds the report is `/legal-hold --status`.